Picture a laptop that loses its network for a minute while a Claude Managed Agents session keeps working. The app reconnects, events flow again, and the transcript has a hole that raised no error. The TypeScript call below, repeated naively after a drop, resumes from the present moment and does not resend what came in between:

```ts
const stream = await client.beta.sessions.events.stream(session.id)
```

The cause is the streaming protocol: session events travel over SSE (server-sent events), which has no replay.